**My colleague says a local session transcript from the Compliance API works like an endpoint log of the user's machine. I'm not so sure. Who's right?**

You are. A local session is one that a user runs on their own machine or in a Claude add-in, such as Cowork or Claude Code, while signed in with a Claude Enterprise account. The Compliance API captures such a session only as its requests reach the Claude API. On-device activity that never reaches the API is absent from the transcript.

Read a local transcript as a record of what Claude was asked to do and what it returned: user prompts, assistant text, and tool calls and results. It is not a record of what occurred on the device.